**Step 1 of tres-data-collection-commit**, a skill in the TRES Finance plugin for Claude Code, confirms authentication. It has Claude call the TRES MCP tool `get_viewer` to verify that the user is authenticated to Tres and to note the `orgName`. That name appears later in the confirmation summary, so the user knows which org the commit, the on-chain data collection run, will go against. If `get_viewer` fails, the skill has Claude tell the user that the TRES MCP is not connected and ask them to connect it before continuing.